**Claude Opus 5 writes essays when I want a paragraph. Is there an API parameter for verbosity, maybe that effort thing?**

Effort is the wrong tool for this. On Claude Opus 5, `output_config.effort` controls thinking volume, and changing it does not reliably shorten the text your user sees. State the length you want in the prompt, and choose effort separately for cost and response time. A Python example:

```python
client = anthropic.Anthropic()

response = client.messages.create(
    model="claude-opus-5",
    max_tokens=4096,
    messages=[{"role": "user", "content": "In one paragraph of under 80 words, explain database indexing"}],
    output_config={"effort": "medium"},
)
```

Here the instruction in the message asks for the short reply.